# Welcome note for a new Safety Case reviewer

You're joining the team that answers Safety Cases for Enterprise Frontier Safeguards on Claude Platform. The feature is in beta, and we use it under our agreement with Anthropic, such as the Internal use only terms, the Commercial Terms of Service and the Service Specific Terms.

**The work.** A Safety Case is Anthropic asking us to look into a set of messages. Anthropic drops a JSON case file into our Case bucket, together with a Transcript for every message it has a copy of. We investigate and write a response file to the same bucket, and Anthropic then closes the case.

**Your access.** We follow Anthropic's recommendation to divide the bucket by prefix. Colleagues who triage alerts read `review-cases/` and `review-notices/` (Safety Notices, which Anthropic can write about our cases), and they don't see prompts or responses. You read those two prefixes as well, and as a reviewer you also read `transcripts/flagged/` and write to `review-responses/`.

**Finding a message.** Open the case file and take `transcripts[].object_key`. On our Amazon S3 bucket it looks like this:

```
transcripts/flagged/4da8b33b-8235-3151-ffb5-1e5cc2230505/MESSAGE_SOURCE_PUBLIC_API_SAMPLING_CALL-msg_01XFDUDYJgAACzvnptvVoYEL.json
```

The folder is the workspace's UUID, so it won't match the `wrkspc_` value in `workspace_id`. A folder called `default` means the messages name no workspace. A `null` key means Anthropic kept no copy, and even with a key, the object may not be in the bucket.

**What disappears first.** Transcripts expire after up to 30 days, so copy any that you'll want later to other storage. Cases, notices and responses stay for 2,555 days (about 7 years) by default. A longer period is set with `ReviewExpiryDays` (CloudFormation) or `review_expiry_days` (Terraform) when the setup file is deployed.